Four recurring jobs serve as models for one-click actions in Anthropic's email-agent demo: mailing a particular recipient, applying one operation to many searched emails, having AI analyze an email before acting on it, and forwarding an email with an AI analysis added. The action-creator skill in the claude-agent-sdk-demos repository titles these common patterns Send Email to Specific Recipient, Bulk Email Operation, AI-Powered Email Processing, and Email Forwarding with Enhancement, each with a short TypeScript example.